**The three kind rules of `ant apply`, in priority order**

Kind rules decide which Claude API resource a file declares when `ant apply` (`ant` CLI 1.30.0 or later) walks a directory. The first match wins:

1. A top-level `type` field in the file.
2. The directory directly containing the file: `agents/`, `environments/`, `memory_stores/`, `deployments/`, or `vaults/`.
3. A file name that begins with the kind, as in `environment_staging.md`.

Rule 3 excludes vaults, which need `vaults/` or `type: vault`. Vault files require CLI 1.34.0 or later.